**Define the helper once, then start a run**

A property-maintenance startup passes the model name and tool list on every request, and its Python developer wants those settings declared in one place. Claude Managed Agents (beta, header `managed-agents-2026-04-01`) separates setup into two calls: one creates an agent, the definition holding name, model and tools, and another starts a session that uses it.

```python
agent = client.beta.agents.create(
    name="Task Runner",
    model="claude-opus-5-6",
    tools=[{"type": "agent_toolset_20260401"}],
)

session = client.beta.sessions.create(
    agent={"type": "agent", "id": agent.id, "version": agent.version},
    environment_id=environment.id,
)
```

The `agent_toolset_20260401` entry supplies the built-in tools, which run in the session sandbox. The session refers to the agent by both `id` and `version`, and it also takes the ID of an existing environment as `environment_id`. Both methods sit under `client.beta`.